**Upgrade runbook: a shell script, a Go sender, and a C# reader on Claude API version `2026-10-21`**

Consider a system with three parts that use beta sessions: a script that adds session resources, a Go program that builds requests and reads events, and a C# program that reads messages. All three meet the same change. A required field limited to one value is now a constant in the C#, Go, Java, PHP, and Ruby SDKs, and its single-member enum type no longer exists. The JSON on the wire is identical to before.

**Step 1: the script (`ant` CLI v2).** No edit is required for `ant beta:sessions:resources add --type file`, which keeps working. You may remove the flag, since `file` is its only value and the CLI sends it.

**Step 2: the Go program (SDK v2).** Enums such as `BetaManagedAgentsTextBlockType` gave way to types from `shared/constant`. Look mainly at `Type` fields under `client.Beta`: Agents, Deployments, Deployment Runs, Dreams, Environments, Memory Stores, Sessions, User Profiles, and Vaults. Remove the field from requests, where it marshals to its value when omitted, and compare with the string in responses. Skip optional fields like `BetaManagedAgentsBashToolConfigParams.Type`, whose enum remains.

```go
anthropic.BetaManagedAgentsTextBlockParam{Text: "Hello Claude!"}

switch event.Type {
case "agent.message":
}
```

**Step 3: the C# program (SDK v13).** Replace each comparison of `message.Type.Value()` with an enum member by a string check. Code that separates union variants with `TryPick*`, `Switch`, or `Match` stays as it is.

```csharp
if (message.Type.GetString() == "agent.message") { }
```